The Rust SDK for the Claude API is in beta. It belongs to a set of eight client SDKs from Anthropic, which are language libraries for calling the Claude API from application code. The other seven target Python, TypeScript, C#, Go, Java, PHP, and Ruby, and none of them carries the beta label. A developer comparing the options should treat Rust as the one exception in the list when release status matters to the project.